Only session work should result in a new container when an orchestrator serves a self-hosted Claude Managed Agents queue. Responsibility for the filtering depends on how items are dispatched. A loop that passes every polled item to the SDK worker's `handle_item` gets it for free, since that method ignores non-session items. A loop that starts containers on its own has to test each item and skip those whose `work.data.type` is not `"session"`.